**Checking Claude Enterprise activity against natural-language policies**

An organization that wants to state its own rules in natural language and have Claude Enterprise activity checked against them can use the integration from Lumia Security. Conversations, files, and session transcripts reach Lumia through the Claude Compliance API, which only the organization's Primary Owner can enable. Lumia then looks for exposed sensitive data, risky behavior, and violations of those policies. Teams planning a rollout should note its status: this is a beta offering, with December 2026 as the planned date for general availability.